**Three CMEK refusal messages, decoded**

When Claude Platform or claude.ai refuses a customer-managed encryption key (CMEK), the wording of the message shows where the problem lies: in the workspace's retention setting, in a key that is already attached, or in the check on the key.

**Message 1**

```text
CMEK keys can only be attached to workspaces in this organization that have inference data retention enabled.
```

*Meaning:* the organization uses legacy zero data retention (Legacy ZDR), and a CMEK key needs a workspace that retains data.

*Action:* change the workspace to **Standard data retention**, then attach the key. The same change makes the **Encryption key** setting appear for a workspace that lacked it.

**Message 2**

```text
This workspace already has a different external key attached.
```

*Meaning:* the workspace has a CMEK key already, and that key can't be replaced.

*Action:* create a new workspace for the different key. Repeating the attach on the old workspace won't swap the keys.

**Message 3 (claude.ai)**

```text
The encryption key couldn’t be added.
```

*Meaning:* the check that claude.ai ran on the key failed. The cause is one of the verification failures for the service that holds the key, which is AWS KMS, Google Cloud KMS or Azure Key Vault. Examples include a wrong organization ID in an AWS KMS key policy, a disabled primary key version in Google Cloud KMS, and an Azure role assignment that hasn't yet taken effect.

*Action:* fix that cause and click **Add key** once more. The details entered earlier are still in the dialog box, so what remains is to select the checkbox, click **Continue**, and click **Add**.